**Q: A colleague told me the performance-report skill in Anthropic's Marketing plugin covers the weak performers as well as the wins, three to five of each. Is she right?**

She is. The skill, in the knowledge-work-plugins GitHub repository, devotes a section to each side. What Worked presents the top 3-5 wins with specific data, a hypothesis for why they performed well, and how to replicate or scale them. What Needs Improvement presents the bottom 3-5 performers, again with specific data, followed by hypotheses for the underperformance and recommended fixes. Both sections frame the explanations as hypotheses, and both end with an action: scaling in one case and fixing in the other.